Anthropic's Carta Healthcare case study explains why traditional attempts to automate clinical data abstraction, the extraction of registry answers from hospital records, often fall short. Volume is only part of the challenge. Clinical documentation, it says, is messy, inconsistent and often scattered across multiple systems and formats. Even within one hospital, the "right answer" to a registry question may require interpretation, reconciliation of conflicting notes and a deep understanding of clinical intent.